Usage tags are a beta feature of Claude Desktop on 3P. Each tag is a label that an administrator defines and users fill in, and its purpose is to show the organization what work costs. An organization that bills its work to clients, for instance, can define a tag called `client`. The value a user enters arrives at the organization's collector along with the usage of that work. An administrator can also have the value sent to the model provider in a request header. Tags need Claude Desktop 18.57950.1 or later, and the request header needs 19.28495.1 or later.